URL rotation for images and documents is compatible with preserved thinking on the Claude API under one condition. The prefix check, which confirms that the conversation before a replayed `thinking` block is unchanged, accepts a rotated or re-signed URL when it serves the same bytes as the earlier one. The allowance depends on the content: it does not extend to a new URL that returns different bytes.